**The 30-day window for memory versions**

Memory versions in Claude Managed Agents are immutable `memver_...` snapshots, one per mutation to a memory in a memory store (beta). Each is kept for 30 days, counted from when it was written. One exception applies: the recent versions of a live memory, meaning one that has not been deleted, are always kept, whatever their age. As a result, a memory that changes infrequently might have history older than 30 days, although other past versions might be deleted after that point.